**Practice problem: how many blocks did this conversation lose?**

*Setting.* A captured Claude Fable 5.1 conversation is replayed on the Claude API in `drop_block` mode. Under preserved thinking, a replayed block whose recorded conversation no longer matches the request is dropped and listed in `input_transformations`, each entry carrying a `path` to the block. Turn 2 produced a `thinking` block P and turn 3 a `redacted_thinking` block Q; no other turn produced thinking. The harness re-rendered its `system` prompt before request 4 and removed the oldest exchange before request 6. Resolving each `path` gives these message positions:

| Request | P | Q |
|---|---|---|
| 4 | 3 | 5 |
| 5 | 3 | 5 |
| 6 | 1 | 3 |

*Question.* Is the loss six, three or two?

*Solution.* Six is the number of entries. It is inflated because a block that fails keeps failing on each later request that carries it, the same effect that turns one edit at turn 3 of a ten-turn conversation into entries on eight responses.

Three is the number of distinct positions (1, 3 and 5). It is wrong because truncation moved the blocks, and position 1 is only P seen again. Compaction shifts indices in the same way.

Two is correct. Follow each `path` into the request body that was sent, then identify P by its `signature` and Q by its `data`. The replay script `drop_block_probe.py` counts this way and stores the path only as part of the record. Its summary would show `distinct_dropped_blocks` of 2, meaning two turns of reasoning lost, a `first_break_turn` pointing at the fourth request, and the patterns seen.